Short on time, an associate asks whether a review of the deck's extracted text is enough, since every word and figure is in it. The ib-check-deck skill, found in the Pitch Agent plugin of Anthropic's anthropics/financial-services repository, says visual verification must not be skipped. Checking how each slide looks catches overlaps, overflow and contrast issues, and none of these show up in text extraction. The skill gives a further reason: a chart with no source citation looks the same as a properly sourced one in the text dump. Claude is therefore told to run the visual checks on each slide in addition to the text-based work.